**Viewing Versus Changing: A Comparison of Areas in the Productive Connector for Claude**

The Productive connector lets Claude work in a user's workspace on Productive, an agency management platform. Its marketplace listing uses different verbs for different areas, and those verbs separate the areas where Claude can change records from those where it looks things up.

| Area | Actions listed | Records covered |
|---|---|---|
| Project management | Create, update | Projects, tasks and subtasks, including assignees, due dates, statuses and dependencies |
| Budgeting and finances | Read, create; check | Invoices, expenses, payments and purchase orders; budget and margin status |
| Sales CRM | Access, update | Deals pipeline, companies, contacts and proposals |
| Docs | Create, edit, delete | Pages and comments |
| Resourcing | View | Team bookings, time off and service allocations |
| People and organization | Look up | People, teams, roles and reporting structure |
| Reporting | Query | Reports across budgets, time, financials, projects and people |

The first four rows include actions that alter the workspace. Among the areas in this table, docs is the only one whose description includes deletion. Finance is split in two: invoices, expenses, payments and purchase orders can be read and created, while budget and margin status is something Claude checks.

The last three rows are described with retrieval verbs alone. Resourcing information is viewed, organizational information is looked up, and reports are queried.